**Claude Tag direct messages from members without a Claude account**

Claude Tag, Claude working in Slack on Team and Enterprise plans, accepts one-to-one DMs for a limited time from workspace members who haven't connected a Claude account. Slack guests are excluded. The organization's balance pays until the first of three limits is reached: 7 days from the member's first such DM (or from starting the daily briefs Claude Tag offers them), $50 of usage (or the organization's default limit for channels, if that is lower), or 50 sessions. Claude Tag then asks the member to connect an account.